**`starting_at` and `ending_at`: four constraints on Analytics requests**

`starting_at` and `ending_at` are more restricted in Claude's beta Usage and Cost Analytics API than in the legacy Usage and Cost API, which took any date range and paged forward bucket by bucket. First, `starting_at` can't be earlier than January 1, 2026, and must fall within the last 456 days. Second, one request covers 31 days at most. Third, `1m` buckets shrink that span to 24 hours. Fourth, setting `time_bucket_width` makes `ending_at` mandatory. A longer period has to be divided across several requests.